"Model Context Protocol" is the title of a part of the Claude Academy course "Building with the Claude API". It presents the Model Context Protocol (MCP) as the protocol for building modular AI applications. Learners define custom tools and resources, implement MCP servers and MCP clients for standardized tool and resource integration, and handle the full integration lifecycle.